**Getting twelve new analysts into Claude on their first day**

A research director has a spreadsheet of twelve new analysts and wants each one in the company's Claude organization. On Claude Team and Enterprise plans, anyone with the Admin role or above can invite them by email.

For a single person:

1. Go to Organization settings > Members and click "Add member."
2. Enter the email address, which must use one of the organization's allowed email domains.
3. Select the seat type.
4. Set the role and permissions.
5. Click "Add members."

Claude then sends that person an email invitation.

Repeating those steps twelve times is unnecessary. The director can click "Bulk add" and type or paste the addresses, separated by commas or new lines. A list copied from the spreadsheet with one address per line fits that format.